**Q: When does the code-modernization plugin's live pane open on its own?**

A: The live progress pane of the code-modernization plugin for Claude Code opens by itself when three conditions hold: Claude Code is using the fullscreen layout, the terminal is at least 144 columns wide, and the workspace has an `analysis/` directory, which is where the plugin's commands write their findings. To close the pane, press the **hide** button at its top. The pane is built on Claude Code's function hooks, which are early access and off by default, so it loads only when the session starts with this flag:

```sh
CLAUDE_CODE_ENABLE_FUNCTION_HOOKS=1 claude
```